Diego is a marketing analyst who knows what he wants to count but has never learned his company's query language. The data sits in an Elastic Cloud Serverless project, and he asks whether an assistant has tools both for producing a query and for running one.

The Elastic Cloud Serverless plugin in the Claude marketplace lists two tools with ES|QL in their names. ES|QL is the kind of query that the listing says users can run through Claude. The two tools are:

```
platform_core_generate_esql
platform_core_execute_esql
```

The first name carries the verb "generate" and the second carries "execute," so writing and running appear as separate tools. Both belong to the plugin's `platform_core_` group. For Diego, the relevant statement on the listing is that the plugin lets him search and analyze his data using natural language once Claude is connected to the project.